**Where a self-hosted Claude Code session should get its cloud access**

A session that needs credentials should receive them from the wrapper script the operator supplies, not by borrowing whatever the machine underneath can do. Accordingly, the instance profile or node service account on the runner host is scoped to the runner's own requirements and nothing beyond them. In Claude Code self-hosted environments, a public beta for Team and Enterprise plans, this hardening item is called least-privilege host IAM.